**Q: We have Schwab connected, so I figure the Claude for Financial Advisors portfolio review can get everything from there, RMD status included. True?**

Only partly. According to the portfolio-rebalance-review skill in Anthropic's plugin, a custodian such as Schwab covers account registrations, holdings, cost basis and tax lots, and recent flows. It doesn't cover performance, benchmarks or model/target allocations. For performance, the skill draws on a connected portfolio platform: Orion Connect, Addepar or Envestnet/Tamarac. RMD (required minimum distribution) status is a further gap. The skill says that a custodian reports distributions but not RMD status, and that RMD status comes from the advisor or a manual source.